**Q: Where was TELUS planning to take Claude next, and did ethics factor into its choice of vendor?**

At the time of Anthropic's customer story, TELUS was expanding Claude's integration into operational areas such as finance, planning and program management.

Ethics did factor in. The story says TELUS remained guided by a commitment to responsible innovation, which includes deliberately choosing partners aligned with its ethical standards. Justin Watts, Distinguished Engineer at TELUS, put it this way: "We're rooting for Anthropic because we believe responsible AI development must win out in the market."

Looking further ahead, TELUS envisioned Claude enabling seamless information flow across its complex organization and helping team members find new ways to solve business challenges.